A method- or path-limited allow entry in a Claude Tag Bundle has a side effect in Anthropic-hosted environments: Agent Proxy refuses any request to its host that matches no domain entry or Bundle credential. The entry's precedence level makes no difference. Entries for `*` and entries restricted only by port are exempt. Since `methods` defaults to `GET`, `HEAD` and `OPTIONS` on allow entries, a new entry can cut off a `POST` that previously only the environment permitted, unless a credential or a second allow entry matches it. The Claude Tag API is in beta, for Claude Enterprise organizations.